Credentials placed in a Terraform run's environment are visible to more than the provider they were meant for. A configuration that uses the Anthropic Terraform provider may also include a second provider, a provisioner or an external data source, and each of those can read what the environment holds. For Claude API administration, the consequence is a specific warning: a shared runner should never store a long-lived organization admin credential.